Two kinds of thread fall outside async tools in a Claude Managed Agents session: the one that carries out an outcome evaluation and the one that belongs to an advisor. Advisors also affect timing on the thread that asks for help. If a message seems delayed and the status still shows `running`, the thread may be consulting an advisor model, and the message can be held until the advice arrives. Managed Agents is a beta feature.